# Questions about permission modes after a hook approves a plan in Claude Code

These answers concern a Claude Code `PermissionRequest` hook with the matcher `ExitPlanMode`. Such a hook is a shell command that approves Claude's request to proceed once it has presented a plan.

**Which mode is active after the hook approves?**
Claude Code exits plan mode and restores whichever permission mode was in force before you entered it. The transcript reads "Allowed by PermissionRequest hook" in place of the dialog.

**Can the hook start implementation with a cleared context?**
No. The approval dialog can clear context and begin a fresh implementation session, but approval by hook always keeps the current conversation.

**How does the hook choose a different mode?**
It returns a `setMode` entry inside the `updatedPermissions` array. This `command` line moves a terminal session to `acceptEdits`:

```json
"command": "jq -c '{hookSpecificOutput: {hookEventName: \"PermissionRequest\", decision: {behavior: \"allow\", updatedInput: .tool_input, updatedPermissions: [{type: \"setMode\", mode: \"acceptEdits\", destination: \"session\"}]}}}'"
```

**Does that alter a settings file?**
Not with `destination: "session"`, which applies the mode and saves nothing to settings.

**Can the hook switch to `bypassPermissions`?**
Only if bypass mode was already available at session start. That means one of:

- `--dangerously-skip-permissions`
- `--permission-mode bypassPermissions`
- `--allow-dangerously-skip-permissions`
- `permissions.defaultMode: "bypassPermissions"` in user, `--settings`, or managed settings

The switch doesn't apply in a session started in restricted mode, or where `permissions.disableBypassPermissionsMode` has disabled bypass mode. Claude Code also never stores `bypassPermissions` from such an entry as `defaultMode`.